**A customer whose project already held EFS buckets**

Consider an end customer whose Google Cloud project held EFS buckets for another platform 20 days ago. That falls inside the last 33 days, so the new platform should have the customer use a separate project. Buckets from the customer's own organization would lead to the same result. Buckets set on a user profile count as belonging to the platform that set them, and one project may hold EFS buckets for just one organization. The rule covers Enterprise Frontier Safeguards (EFS, beta) on Claude Models on Google Cloud (Google managed).